LinkedIn Posts Skills - Automations.app is a plugin listed on the Claude marketplace at claude.com. It bundles 12 skills, each a set of instructions for one kind of LinkedIn writing task, all aimed at organic posts. Between them the skills cover editorial planning, thought leadership, tutorials, case studies, launches, carousels, media, polls and analytics.